**Why a convincing agent transcript is not proof**

An agent can describe its fix fluently, and an LLM judge reading that description scores only the description. To measure whether a Claude agent that edits files or data actually succeeded, give it a throwaway workspace, let it run, and inspect the results programmatically. Keep rubric or pairwise judges for matters of taste that no check can detect: readable code, a minimal diff, a good PR description. This approach is called grading the end state rather than the transcript.